**Auxi plugin for Claude: does its skill cover brand checks too, or only edits?**

It covers both. The Auxi plugin in the Claude marketplace includes a skill named "auxi", and its description opens with "Operate PowerPoint through auxi: edit, format, check and brand-check slides and decks." That names four kinds of work: editing, formatting, checking and brand-checking, applied to slides as well as decks. The skill comes alongside the auxi connector and teaches Claude which auxi tool fits a given request. Most of those tools work only while the auxi add-in is running in PowerPoint.